Aiko wrote a script that matches AWS session names against her company's staff directory to report Claude usage on Amazon Bedrock. Most rows match, but a colleague with an accented letter in his email and another with a very long address never do.

The mismatch comes from how the Claude apps gateway builds the per-developer assumed-role session names it creates when `session_name` is set in `assume_role` (Claude Code v2.1.281 or later). ASCII letters, digits, and the characters `_+,.@-` pass through unchanged. Any other character appears as `=XX` hex, once per UTF-8 byte, so a letter that takes two bytes produces two such groups. A name longer than 64 characters becomes a prefix plus a hash.

Aiko's script should apply the `=XX` encoding to directory emails before comparing them, and treat names over 64 characters as a separate case.